**Q: Can I recolor Claude Code with a mod? I'd like the same palette in the Desktop app and in my terminal.**

You can recolor the Desktop app's Code tab, but not the terminal, where Claude Code keeps its own colors.

A mod is a plugin with a manifest, a `hooks.json` and a code file. There are two ways to get one that sets colors: ask Claude for it, or write it yourself. Either route requires Claude Code v2.1.324 or later in the Code tab, so check the version there first. If you use a third-party provider instead of a Claude account in Claude Desktop v5.11492.5 or earlier, the Code tab also keeps its own colors.